A Python application often wants two things from a streamed Claude API response: text to display as it arrives, and the whole message afterward. The Python SDK's recommended helper covers both, because it accumulates state during the stream. That helper is `messages.stream()`. Its `text_stream` gives the chunks, and its `get_final_message()` gives the accumulated message.

```python
with client.messages.stream(
    model="claude-opus-5-6",
    max_tokens=64000,
    messages=[{"role": "user", "content": "Explain tides"}]
) as stream:
    for chunk in stream.text_stream:
        print(chunk, end="", flush=True)
    final = stream.get_final_message()
```